**A truncated preview and a file path where a tool result was expected**

An agent in Claude Managed Agents calls a tool and gets back only the shortened form of the result, along with a path. The rest has not been lost. The result was longer than 100,000 characters (about 25,000 tokens), so the complete text was saved to a sandbox file at that path, and the agent can open it with the built-in `read` tool. This is the large tool output offload, which happens automatically and needs no setting from the developer.